# Session Threads in the Claude API's Beta Sessions API

In the Claude API's beta sessions API, a thread is addressed through the session that contains it. Every thread path begins with `/v1/sessions/{session_id}/threads`, where `{session_id}` is a placeholder for the session's identifier. Paths that concern one particular thread add a second placeholder, `{thread_id}`.

Three endpoints operate on threads themselves:

```
GET  /v1/sessions/{session_id}/threads
GET  /v1/sessions/{session_id}/threads/{thread_id}
POST /v1/sessions/{session_id}/threads/{thread_id}/archive
```

The first line is List Session Threads. It needs only the session identifier, because it addresses the collection of threads and not a single member. The second line is Get Session Thread, which appends the thread identifier to the same path and also uses GET. The third is Archive Session Thread. It differs from the other two in its method, which is POST, and in the `archive` segment that follows the thread identifier.

Alongside these endpoints, Managed Agents defines a type for a thread's status, named `BetaManagedAgentsSessionThreadStatus`. It is limited to four string values:

- `"running"`
- `"idle"`
- `"rescheduling"`
- `"terminated"`

None of the four values is spelled "archived", even though an archive endpoint exists. Code that branches on `BetaManagedAgentsSessionThreadStatus` therefore has exactly these four cases to cover, each written in lowercase.